`status_code` is the attribute of `anthropic.APIStatusError` that holds the status code of a Claude API error in the Python SDK. When a stream raises this exception, the handler binds it with `as e` and reads `e.status_code`. The example wraps a stream opened on the SDK client `client` and prints the code.

```python
try:
    with client.messages.stream(
        model="claude-opus-5-6",
        max_tokens=64000,
        messages=[{"role": "user", "content": "Write a story"}]
    ) as stream:
        for text in stream.text_stream:
            print(text, end="", flush=True)
except anthropic.APIStatusError as e:
    print(f"API error: {e.status_code}")
```